The header, first of the ten parts in the fallback structure of the proposal-builder skill (Anthropic's Small Business plugin), identifies the parties and the document. It holds the owner's business name and contact, the customer's name and contact, the date, a proposal number and a validity date. According to the skill, the validity date protects the owner when material prices move. The eighth part, "Terms", sets out the deposit, payment schedule, change-order process, warranty and validity window.